An e-commerce company's approval screen lets team leads review staff who want a bigger monthly Claude allowance. For every person in the queue, the backend makes a second call to learn their cap and how much they have spent.

The Spend Limits API, for Claude Enterprise organizations, usually makes that second call redundant. A pending spend limit increase request, created when a member clicks **Request more usage** in claude.ai, normally carries a live `spend_summary`. It holds the requester's current effective spend limit (the cap that applies to them) and period-to-date spend, enough to decide from the results of `GET /v1/organizations/spend_limit_increase_requests` alone.

The screen still needs a null check, since `spend_summary` might be `null` if it could not be computed. In that case, `GET /v1/organizations/spend_limits/effective` reports each member's effective limit and spend. Both endpoints need an Enterprise Admin API key with `read:spend_limits`.